Building a full-stack app or website by talking it through is the idea behind Lovable, a software creation platform listed in the Claude Marketplace. The work begins with a description of the desired product. From there, the platform acts as a technical partner, producing the app or site and revising it together with the person who asked for it, all by means of conversation.